**Q: I've been claiming monthly API credits on Claude Ultra, and I'm about to upgrade us to Team. I figure the credit setup just carries over automatically. Anything I'm missing?**

It doesn't carry over. If you claimed monthly API credits on a Claude Max or Ultra plan, that Max/Ultra link ends when you upgrade to a Team plan. The team's credits have to be claimed separately, under two conditions. The person claiming them must be a Team Owner or Primary Owner, and the Team plan must have been active for seven days before the claim can be made.